**Adding a chat to a local session with `@`**

Typing `@` in the prompt box of a local session in the Claude Desktop Code tab lets you pick a claude.ai chat and add it to the prompt. A local session is one that runs on your machine. The original chat stays where it is, unlike **Move to Claude Code**, which archives it. This option is rolling out gradually. Claude Code saves a copy of the added chat on your computer, which later sessions can read.